**Worked Example: Planning and Reviewing with Facebook Posts Skills - Automations.app**

Suppose a team runs a Facebook Page, has a business goal, and wants to plan organic posts and later judge how they performed. Three skills in Facebook Posts Skills - Automations.app, a plugin in the Claude marketplace, fit that situation. The order below is one way to use them, and the skill descriptions follow the plugin's listing.

**1. Narrow the goal.** The team brings its business goal to `facebook-post-editorial-brief`. The skill converts the goal into a focused brief for an organic Page post, centered on a single reader outcome and paired with evidence that can be measured.

**2. Lay out the schedule.** Next the team turns to `facebook-post-content-calendar` for a realistic calendar of organic Page posts. Four elements make up the plan: themes, timing hypotheses, owners and dependencies. The listing's word for the timing element is "hypotheses."

**3. Compare the results.** Once posts have been live, the team wants to know how its formats and themes stack up. `facebook-post-format-performance-review` is built to make that comparison fair. It uses matched observation age, so that the posts being compared have been observed for matching lengths of time, and it works with explicitly scoped outcomes.

**What stays outside the example.** If the team also ran Ads or Reels, these three skills would not cover that work, and they would not publish the planned posts either. The listing attaches the same restriction to each one: "For organic Page posts only; not Ads, Reels or publishing."